`waypoints/02_protocol_metadata.json` is a file of about 1KB that Step 2 (Protocol Foundation) of the clinical-trial-protocol skill, in the anthropics/healthcare repository, creates alongside the drafted protocol text. It records the intervention's ID and name, the protocol version and date, the study design, enrollment target, primary endpoint, duration in months and regulatory pathway. The pathway is IDE for medical devices or IND for drugs. These descriptive fields look like this:

```json
{
  "intervention_id": "[from metadata]",
  "intervention_name": "[from metadata]",
  "protocol_version": "1.0 Draft",
  "protocol_date": "[current date]",
  "study_design": "[from Step 1]",
  "enrollment_target": "[from Step 1]",
  "primary_endpoint": "[generated in Section 4]",
  "duration_months": "[from Step 1 or generated]",
  "regulatory_pathway": "[IDE or IND]"
}
```